HIPAA readiness is a setting that blocks Enterprise Frontier Safeguards (EFS), Anthropic's beta offering for Claude. It can't be turned off after it has been turned on, and an organization that has it on can't get EFS. For an internal organization, meaning the separate organization for staff use of Claude at a company that offers EFS to customers, HIPAA readiness has to stay off if EFS is wanted.